**Glossary: configuration terms for thinking and extended thinking on the Claude API**

**`thinking` field.** This is the field that configures thinking on the Claude API. Its values are not defined once for the whole platform. What happens with each value is specified model by model, so a statement such as "this value does X" is incomplete until it names the Claude model that receives the request.

**Display defaults.** Thinking configuration includes defaults for display. They are part of the configuration rules, alongside the values of the `thinking` field, and a developer who sets nothing about display should know which default is in force.

**Limits with thinking.** A request that uses thinking is subject to limits that come with the feature. These belong to the configuration rules too.

**Extended thinking.** Claude Platform gives extended thinking its own reference, apart from the thinking configuration rules. That reference covers five topics, given in the next entries.

**Budget rules.** Extended thinking is governed by rules about its budget.

**Model support.** Whether extended thinking is available is stated for each model, so support on one Claude model is no evidence of support on another.

**Interleaving, turn structure and caching.** The remaining three topics are interleaving, the way a turn is structured, and caching. Each has documented rules for extended thinking, which means that a valid budget on a supported model settles only two of the five topics.

Two entries in this glossary depend explicitly on the model: the treatment of each `thinking` value and support for extended thinking.